After each long run of a family-history research agent, a genealogy site's developer pastes logs into a spreadsheet. She wants to see where the time went, what the run cost, and which parallel strand of work did what.

The session viewer in the Claude Console shows this without an export. It was redesigned on August 19, 2026, with three parts. A timeline minimap gave an overview of the session. The transcript was grouped by model request, so each call to the model could be read as a unit. An Inspector panel held session details and cost, raw events, per-tool statistics, mounted resources, and per-thread activity.

For her questions, she opens the session in the Console and uses the minimap for the overall shape of the run. The Inspector then supplies the cost and the per-thread activity, and its raw events replace the pasted logs.